**Having the Desktop app retry a turn after a session limit**

When a session limit interrupts a turn in the Code tab of the Claude Desktop app, the app can retry that turn once the reset has passed and show the planned retry time on the session-limit card. To stop automatic continuation, clearing the option in the app must be paired with disabling automatic continue in the Claude Code CLI. The option is the card's **Auto-continue when limits reset** checkbox.